`anthropic.Anthropic(max_retries=10)` builds the Python SDK client in Anthropic's example loop for async tools, which run slow work in the background through the Claude Messages API. With this setting, a failed request is retried up to 10 times, while the SDK's default is 2. The example raises the number so that a short API overload doesn't end the loop during a running call.

```python
import anthropic

client = anthropic.Anthropic(max_retries=10)
```